**Worked example: a forecast from QuickBooks, Shopify and Ramp**

Consider an owner with QuickBooks, Shopify, Ramp and Stripe connected who asks for a cash forecast from the cash-flow-snapshot skill in Anthropic's small-business plugin (repository anthropics/knowledge-work-plugins). The skill's `v2_sources.md` reference file adds ledgers, Shopify and Ramp to an otherwise unchanged forecast model, and it has Claude pull everything in one parallel batch, since owners stop waiting when five systems are queried serially.

QuickBooks supplies accounts receivable (AR) aging, recurring costs and the balance sheet. Accounts payable (AP) takes two calls. The total is the balance sheet's A/P line. The timing comes from `qbo_accounting_get_ap_aging_detail` with `due_before` set to the forecast horizon, with rows bucketed by due date and credits kept apart. Left unconstrained, that detail call overflows. The AP aging summary is never used, because it nets vendor credits and goes negative.

From Ramp come outstanding card transactions and unsubmitted expenses, added as a known outflow despite having no ledger entry yet. The skill regards uncoded card spend as the most common reason a forecast is quietly wrong, and its sample disclosure reads:

```
Outflows include USD 4,180 in card spend from Ramp that hasn't hit QuickBooks
yet. Without it this forecast would be about USD 4k optimistic.
```

Suppose Stripe's authorisation has lapsed. The output lists what was used and what was missing:

```
Built from: QuickBooks (AR, AP, fixed costs), Shopify (payout timing), Ramp
(uncoded card spend).
Not available this run: Stripe — auth expired. Any Stripe revenue is missing
from these inflows.
```

Named inputs make the forecast defensible when the owner takes it to a lender. The skill ranks the second half as more important: knowing the gap lets an owner judge the number, while an owner unaware of it trusts the number completely.